The application goes first when a single group of Claude's parallel tool calls contains both kinds of tool, for instance `code_execution`, which Anthropic runs, and a developer's own calendar lookup. The Claude API holds the server tool back until the client tool's results have been returned, and then executes it. This state is recognizable by `stop_reason: "tool_use"` appearing alongside a `server_tool_use` block that is still missing its result block.